**Set Up Slack Channel (Claude beta API)**

Set Up Slack Channel is the Claude beta API endpoint that sets a Slack channel up for Claude Tag and returns the channel with its identifier.

```
POST /v1/organizations/claude_tag/slack_channels
```

The request can be repeated. A channel may already be set up in one of three ways: in claude.ai, by Claude's first use in the channel, or by an earlier request. In any of those cases the endpoint returns the existing channel.